In an e-book converter's agent code, the helper that builds tool replies has two branches, one for "job started" and one for "job partly done". The developer is hunting for a second status value to use in the latter.

Both branches use the same one. With async tools on the Claude Messages API, `status: "running"` may appear on either kind of `tool_result`, and its position decides what it means:

- On the first result, the one in the `user` message right after the call, it makes the call an async call.
- On a late result, any later one for that call, it makes a progress update.

The call stays open in both cases, and it ends when a `tool_result` without the status arrives. One helper with different `content` text covers both branches. Models older than Claude Opus 4.8 return a 400 error for running or late results.